# One sentence, three resources: how trust is written down in Workload Identity Federation

The whole configuration of Workload Identity Federation (WIF) for the Claude API can be read as one sentence: "tokens signed by issuer X, with claims that look like Y, may act as service account Z." Each part of that sentence corresponds to a resource created in the Claude Console, and all three resources have to exist before any workload can federate.

**Issuer X** is a federation issuer, whose ID starts with `fdis_`. It registers an OpenID Connect (OIDC) identity provider that the organization already operates: AWS IAM, Google Cloud, or any other standards-compliant OIDC issuer.

**Service account Z** is the identity that the workload acts as inside the Anthropic organization. Its ID starts with `svac_`.

**Claims that look like Y** belong to the federation rule, whose ID starts with `fdrl_`. The rule joins the other two resources and adds a permission: when a JWT from issuer X carries claims that look like Y, mint a token for service account Z with scope S. An issuer is not limited to one rule. A platform team can attach a separate rule for each team, namespace, or permission level.

At run time the workload presents a signed JWT from its identity provider. Anthropic validates it against the configured trust and hands back a short-lived access token bound to the service account. Both the OIDC token going in and the Anthropic token coming out are short-lived, so nobody has to mint a static secret, keep it in CI, or rotate it, and no such secret exists to leak. Federation is still only as strong as the identity provider that signs the JWT.